# When Claude Code's saved login stops being valid

A saved login that has become invalid is replaced by typing `/login` at the Claude Code prompt and signing in again. A long-lived token held in the environment variable `CLAUDE_CODE_OAUTH_TOKEN` produces identical wording once it is revoked or expires, so the text alone doesn't reveal which credential failed. If a failed refresh has already cleared the login, the `Login expired` error applies instead. Otherwise Claude Code shows `OAuth token revoked · Please run /login` or `Please run /login · API Error: 401 OAuth access token has expired ...`.